Resource templates in the Model Context Protocol (MCP) describe the URIs that a server accepts. The MCP Filesystems Working Group charter plans to go further than templates by investigating search and glob matching evaluated by the server. With that capability, a client could find content without listing and reading every resource. The charter groups this server-side search with scoped listing and directory traversal as the ways a client discovers content on a server.